**Q: My message to Opus 5.5 was completely harmless, but Claude switched models anyway. Doesn't the safety check only look at what I typed?**

No, it looks at more than your latest message. Claude Opus 5.6, Opus 5.5 and Opus 5 run automated safety checks, called classifiers, on every user request, and those checks review everything the model reads. That includes memory, content from connectors, web search results and files. A fallback, where Claude re-runs the request on a less capable model, can therefore be triggered by content you never typed. If your own wording seems innocent, the trigger may have been a file or a web search result that Opus 5.5 read.